A biostatistician at a hospital had a table of patient records and wanted help fitting a survival model. She had used the Claude Science desktop app for public datasets and was about to open this file in it too.

That file doesn't belong there. The Claude Science desktop app isn't covered under Anthropic's Business Associate Agreement, so protected health information must be kept out of Claude Science. Having the app installed on a hospital computer doesn't change this, because each request to Claude carries the conversation so far to Anthropic, including prompts, the contents of files Claude has read, and code and command output.

This rule is stated for the standalone desktop app, whose access ended on December 16, 2026, and on January 8, 2027 for Enterprise.